`web_fetch` and `web_search` are tools that Claude Managed Agents does not support on Amazon Bedrock. The restriction is enforced when a session's tool list is replaced through `agent.tools` in the beta Update Session endpoint, `POST /anthropic/v1/sessions/{session_id}`. If a `configs` entry in the submitted tools names either of these two tools, the request fails with a 400 error.